Conversation content from an end customer's Claude API requests stays out of the record that attributes those requests to the customer. That record is limited to the details the developer chose to send, along with statuses set on Anthropic's side, namely program status and enforcement status where any apply. On Claude Platform it is called a user profile, and a developer creates one for each end customer.